After a week of testing, Tomasz has left a pile of dummy end-user records in Anthropic's API. He needs to see what exists and throw away the fake entries before his travel-booking assistant launches.

Those records are user profiles, and the Anthropic Python SDK has a method for each half of the job. Calling `client.user_profiles.list(**params)` sends GET /v1/user_profiles and gives back a `SyncPageCursor[UserProfile]`. Calling `client.user_profiles.delete(user_profile_id)` sends DELETE /v1/user_profiles/{user_profile_id} for a single profile.

```python
# client is the SDK client; params holds the list request's parameters
profiles = client.user_profiles.list(**params)
deleted = client.user_profiles.delete(user_profile_id)
```

The return types differ, which matters for the type hints in his cleanup script. Listing yields `UserProfile` objects inside a `SyncPageCursor`, while deleting returns a `DeletedUserProfile` rather than a `UserProfile`. Tomasz calls `delete` once for each dummy profile's ID.